**Where the customer's setup file comes from**

After an Admin API registration of a customer's bucket, the customer still needs something to run. A Google Cloud Storage customer needs a Terraform file plus a pair of `terraform` commands with their user profile ID in them, and an Amazon S3 customer needs a setup file with its commands. In Enterprise Frontier Safeguards (EFS) on Claude Platform, you fetch either set from the Claude Console and hand it over.